**Shell mode and voice dictation in Claude Code**

Shell mode changes how Claude Code finishes a voice dictation: the transcript is inserted, and Claude Code waits for `Enter` instead of submitting it. This holds in tap mode, where the second tap normally sends the prompt. It also holds with `autoSubmit` on, the setting that normally sends the prompt when the held key is released:

```json
{
  "voice": {
    "enabled": true,
    "autoSubmit": true
  }
}
```

The behavior requires Claude Code v2.1.333 or later.